A platform engineer at a logistics company already keeps her infrastructure in Terraform files and wants the access groups of the company's Anthropic organization to go through the same reviewed, versioned workflow. The Anthropic Terraform provider, published in the GitHub repository anthropics/terraform-provider-anthropic, includes a resource for this: `anthropic_beta_rbac_group`, which manages an RBAC Group (a role-based access control group) as code. Running `terraform init` installs the provider from the Terraform Registry for any configuration that uses `source = "anthropics/anthropic"`, the only official source address.

She should plan for maintenance before she depends on it. The provider is public beta pre-release software, and Anthropic warns that as development continues there may be breaking changes that require updates to her configuration. Bug reports and feature requests go to the repository as GitHub issues.